**I cap my Claude agent at a fixed number of model calls, but runs that hit the cap return nothing. How do I fix that?**

Add a last-call message. A turn cap, which is a limit on model calls enforced by your code, is a crude stop for a loop that never records an answer. On its own it ends the task wherever the agent happens to be, which can be mid-lookup with no answer. A last-call message tells the model, one call before the cap, that its next call is its last. With that warning, the model spends its final call recording its best answer. Keep the cap as the stop and let the message act as the signal the model can see.